`inference_geo` does not divide Claude API rate limits: they are shared across all of its values. Requests with either of these settings draw from the same rate limit pool:

```text
inference_geo: "us"
inference_geo: "global"
```

The parameter is named `inferenceGeo` in the Java and PHP SDKs and `InferenceGeo` in the C# and Go SDKs.